A `try`/`except` wrapper around tool code guarantees that a Claude Managed Agents (beta) custom tool call gets an answer. The wrapper matters because a call stays open until it has a result. Both branches set `text` and `is_error`, and the `user.custom_tool_result` is sent afterward. Here `run_deploy` stands for the developer's own deployment function.

```python
from anthropic import Anthropic

client = Anthropic()
session_id = "sesn_..."


def deploy(call_id: str, tool_input: dict[str, object]) -> None:
    try:
        text, is_error = run_deploy(tool_input), False  # Your own code
    except Exception as error:
        text, is_error = f"Deploy failed: {error}", True
    client.beta.sessions.events.send(
        session_id,
        events=[
            {
                "type": "user.custom_tool_result",
                "custom_tool_use_id": call_id,
                "content": [{"type": "text", "text": text}],
                "is_error": is_error,
            },
        ],
    )
```